A developer at a property insurer tested his Claude claims-summary prompt on tidy example claims he found online. The results looked excellent, but he has no idea how the prompt handles the forms that actually arrive.

His eval, the test that models take on inputs with expected answers, was built from the wrong material. Claude Academy's Introduction to Evals course says that cases (inputs paired with their expected answers) should be task-specific and drawn from your own real inputs, since sample data reveals only how a model performs on samples. He should rebuild the set from claims his company really receives and write the expected answer for each. The course puts one point above the others: the mix of cases should resemble what production sends. If his real inbox holds several kinds of claim, the set should reflect that blend.